Beatriz oversees engineering quality at a company where many repositories get Code Review through their GitHub organization. Asked how thoroughly one of them was being reviewed, she wanted the answer from the settings page instead of the spreadsheet she had been keeping.

The Repositories table in Code Review settings was improved in Claude Code 2.1.334 (December 1, 2026). It began showing the review level for repositories reviewed through their GitHub organization. It also opened to repositories you add.

To answer the question, Beatriz goes to Code Review settings, finds the repository in the Repositories table and reads its review level there. When she adds repositories herself, the table opens to those additions.